SEP-986, the Model Context Protocol (MCP) proposal on tool name format created on 2025-07-16, lists four example names that are valid under its rules:

```
getUser
user-profile/update
DATA_EXPORT_v2
admin.tools.list
```

Together they show mixed case, a dash with a forward slash, uppercase letters with underscores and a digit, and dots. The proposal is preserved as a historical record of the accepted design, and the current MCP specification is authoritative.